**Q: I'm new to openpyxl. What does the sample script in Anthropic's xlsx-author skill actually look like?**

The xlsx-author skill, in the earnings-reviewer plugin of the anthropics/financial-services repository, gives this example:

```python
from openpyxl import Workbook
from openpyxl.styles import Font, PatternFill

wb = Workbook()
ws = wb.active; ws.title = "Inputs"
ws["B2"] = "Revenue"; ws["C2"] = 1_250_000_000
ws["C2"].font = Font(color="0000FF")           # blue = hardcoded input
calc = wb.create_sheet("DCF")
calc["C5"] = "=Inputs!C2*(1+Inputs!C3)"        # black = formula
wb.save("./out/model.xlsx")
```

It creates a `Workbook()` and renames the active sheet "Inputs" through `ws.title`. The hardcoded revenue figure is coloured blue with `Font(color="0000FF")`. A calculation sheet is added with `wb.create_sheet("DCF")`, and its formula is written as a string that points back to the Inputs sheet. The last line saves the file to `./out/model.xlsx`.